Customer-managed encryption keys (CMEK) on Claude Platform let an organization protect stored data with a key of its own. The core coverage includes message content, the configuration of MCP and tools, and files and attachments. For files, the delivery route makes no difference: an attachment sent inline with a request and a file uploaded through the Files API are both encrypted with the customer's key.